"Is the setup worth the effort?" is a question that engineers often ask before trying Claude Code, and the effort depends on how they plan to use it. In the terminal, installation takes about two minutes. With Claude Desktop already on hand, no installation is needed at all, since signing in and opening the "Code" tab is enough to reach Claude Code. A single run of the `/init` command is all it takes to start working.